`url` and `organization_uuid` are two fields of the `compliance_api_accessed` activity that a request to the Compliance API's Security posture endpoint, `GET /v1/compliance/organizations/{organization_id}/security_posture`, records. The `url` field names the organization that was read. The `organization_uuid` field is `null` when the request used a key for the parent organization, which is the kind of key that can name any linked organization. The activity is recorded when the request passes the key, scope, and version checks without a query parameter.